**Timeline: three September 2026 changes to cache diagnostics on the Claude API**

Cache diagnostics, an opt-in feature of the Messages API, changed in three dated steps. Code written before them may rely on behavior that no longer holds.

*September 9, 2026: storage became tied to the object.* The API began storing a request's fingerprint, the record that a later turn refers back to through `previous_message_id`, only when the request body includes the `diagnostics` object. A request carrying nothing but the `cache-diagnosis-2026-04-07` beta header was still accepted, yet it left no fingerprint. A later turn that points `previous_message_id` at such a request reports `previous_message_not_found`. Put `diagnostics` on every turn, and begin the first turn like this:

```json
{"diagnostics": {"previous_message_id": null}}
```

*September 18, 2026: the response field became constant for header users.* When a request sent the beta header, its response started to include the `diagnostics` field every time. The value was `null` if the request had no `diagnostics` object. Before that date the field was left out in that case.

*September 23, 2026: the beta ended.* Cache diagnostics left beta on the Claude API, and the header stopped being required. Including the `diagnostics` object on a Messages request is the way to opt in, and requests that keep sending the header work as before. The constant field also spread beyond header users: responses from `POST /v1/messages` began to carry `diagnostics` in all cases, with `null` for requests that did not include the object.

One consequence for client code is that the presence of the `diagnostics` key in a response no longer shows that a request opted in. Test whether the value is `null` instead.